**`thread_continue_in_flight`: wait or replay**

`thread_continue_in_flight` comes back with status 400 when another continue request from the same response `id` has not yet completed on a message thread (beta, Claude Messages API). In most cases the request still running is the client's own earlier attempt. Two responses are valid: let that attempt finish and continue from the response `id` it produces, or replay by sending the full conversation in a new create request.